A new support engineer inherits a shared inbox full of questions from developers who integrate with Zoom Contact Center, and she wants to know which problems keep coming back before she writes replies one by one. The Zoom plugin, a partner-built Claude plugin in Anthropic's knowledge-work-plugins GitHub repository, includes a reference file that fits her need. Its title is "Forum-Derived Top Questions (Contact Center)", and it lives at `partner-built/zoom-plugin/skills/contact-center/references/forum-top-questions.md`. The file is a checklist of the most common recent Developer Forum asks for Zoom Contact Center integrations, and each recurring ask comes with an answer pattern. Its topics cover Smart Embed login and origin problems, 401 errors on Contact Center endpoints, missing events, recordings and transcripts, analytics pagination, and limits on data availability. She can match each incoming message to a topic and follow its pattern.